`user_actor` is the `type` of an object that represents an organization user in the response of the Claude API's beta Approve Spend Limit Increase Request endpoint. It can appear as `actor` (who submitted the request) or `resolved_by` (who approved or denied it).

```json
{
  "deleted": true,
  "email_address": "email_address",
  "name": "name",
  "type": "user_actor",
  "user_id": "user_01WxYzAbCdEfGhJkMnPqRsTu"
}
```

`name` and `email_address` are null when the account is unavailable or deleted, and `deleted` is true only for deleted accounts.